# Code review: a Claude API wrapper built on the Anthropic TypeScript SDK

A pull request adds this helper, which needs both a response header and the message content:

```typescript
const client = new Anthropic({ logLevel: "off" });

const response = await client.messages
  .create(
    {
      max_tokens: 1024,
      messages: [{ role: "user", content: "Hello, Claude" }],
      model: "claude-opus-5-6"
    },
    { headers: { "anthropic-version": "My-Custom-Value" } }
  )
  .asResponse();
```

**The version header.** The SDK already sends `anthropic-version` on its own, set to the API version that matches the SDK's major version. A per-request override through the second argument is allowed, but it might lead to incorrect types and other unexpected or undefined behavior. The pull request gives no reason for it, so it should go.

**The raw-response method.** `.asResponse()` yields the `fetch()` `Response` as soon as a successful response's headers arrive, and it never reads the body. That serves custom parsing, which this helper doesn't do. `.withResponse()` is the better match: for a non-streaming call like this one it parses the body before returning and supplies `{ data: message, response: raw }`.

**Error handling.** A status check on the returned object would never see an error status. Both methods throw an `APIError` in that case, so the helper or its caller needs to catch it.

**The log level.** The author chose `'off'` to get a silent console. It does suppress log messages, including the warnings and errors that the default `'warn'` level shows. Deprecation warnings are an exception and can appear at every level, `'off'` among them. Warnings about a deprecated model or `thinking` setting go through `console.warn`, and adding a custom logger wouldn't redirect them.